Notes like "Try it without the frame" or "(No template this time)" are kept off differentiated science worksheets so that students meet each task on its own terms. When a support drops away, for instance a structured observation sheet provided for Task 1 and omitted for Task 3, nothing on the page points out the change. This silent removal is part of rule R6, "Invisible modifications," in the science reference of Anthropic's `k12-lesson-differentiation` skill.